**No plugin permissions warning and no synced skills in Claude Code**

Installing or enabling a Claude Code plugin may show no permissions warning, and `claude plugin details` may list no permissions. In the same session, skills and plugins enabled on claude.ai may fail to arrive in the terminal automatically. Both symptoms follow from feature-flag fetching being off, meaning Claude Code isn't retrieving flags from Anthropic. Sync alone has a way through: from v2.1.341, it can run when `DO_NOT_TRACK` or `DISABLE_TELEMETRY` is the only cause, provided the remaining sync requirements are met.